A release manager is adding two commands to her team's Claude Code plugin. One has instructions already written in a Markdown file. The other is a single sentence, and creating a separate file for it seems excessive.

The `commands` key in the plugin manifest, `.claude-plugin/plugin.json`, handles both. It can be an object that maps each command name to a definition. A definition either points to a file with `source` or holds the command's text inline with `content`:

```json
{
  "name": "deploy-tools",
  "commands": {
    "status": {
      "source": "./commands/status.md",
      "description": "Show the current deployment status"
    },
    "about": {
      "content": "Explain what the deploy-tools plugin provides.",
      "description": "Describe this plugin"
    }
  }
}
```

Here `status` reads from a file and `about` needs none. The file `./commands/status.md` has to exist in the plugin directory, because `claude plugin validate` fails on a missing path.